Being a long-running HTTP server rules out Lambda and Cloud Functions as hosts for the Claude apps gateway. A team that wants serverless hosting can use Cloud Run instead, with one condition attached. The service has to avoid cold OIDC discovery (OIDC is OpenID Connect, the protocol the gateway uses with the identity provider), and the Cloud Run setting that achieves this is `min-instances: 1`.